**Keeping owners from hunting for a vanished row**

If a metric disappears from a report without explanation, the owner takes it for a data problem and goes looking for one. The remedy is to keep the row, print "n/a" and state why, as in `**Labor** — n/a (QuickBooks payroll accounts unavailable this run)`. A line at the bottom beginning "Not available this run" then names each unavailable data source one more time. Claude is directed to report gaps this way by the output template of report-builder, a skill in Anthropic's small-business plugin.